To let every Admin and Owner of a Claude Enterprise organization reach Anthropic's human support team, check one box while configuring the Support contacts setting, which determines who gets human help. An organization that prefers to take this access away from its Admins and Owners clears the same box. Its label is Always include Admins and Owners.